**Definitions as files rather than as API calls**

Claude Managed Agents (beta) can be reached in three ways: raw HTTP requests to its endpoints, SDK methods such as Python's `client.beta.agents.create`, or the CLI. The last two sit on top of the first, since both drive those same endpoints. For the specific job of defining agents and environments, most users should write the definitions as files, keep them in version control and sync them from the command line. The command that does the syncing is `ant apply`.